**Windows-MCP: native Windows integration**

Windows-MCP, an open-source MCP server in the Claude marketplace that connects AI agents to Windows, names "Seamless Windows Integration" as its first key feature. The listing states that it interacts natively with Windows user interface (UI) elements, opens applications, controls windows and simulates user input. It ends that list with "and more", so these four abilities are not presented as the complete set.